`routes` and `log_level` are two fields in the configuration of `mcp-proxy`, the proxy in the Claude Enterprise MCP tunnel stack. `routes` is required and has no default. It's a map whose keys are route names and whose values take the form `scheme://host:port`, with no path after the port. `log_level` is optional, defaults to `info`, and accepts four values: `debug`, `info`, `warn`, or `error`.